Marcus's Claude Code cloud sessions reinstall the same Node packages on every start and resume. His SessionStart hook, a command that runs after Claude Code launches, calls `scripts/install_pkgs.sh`, which can skip that work by comparing hashes:

```bash
cd "$CLAUDE_PROJECT_DIR" || exit 1
hashes=node_modules/.install_pkgs.sha256

if ! sha256sum --check --status "$hashes" 2>/dev/null; then
  rm -f "$hashes"
  if npm install; then
    sha256sum scripts/install_pkgs.sh package.json package-lock.json > "$hashes" || rm -f "$hashes"
  fi
fi
```

Old hashes are deleted first, so a failed install runs again next time, and new ones are saved only after success. If the hash file is missing in a cloud session, Marcus asks Claude to run `npm install` and report the error.

Other files that `npm install` reads, such as a workspace's `package.json`, an `.npmrc` or a `postinstall` script's inputs, must join the `sha256sum` command that saves the hashes. Otherwise old packages remain after those files change.